**What to store for each linked customer, and who writes the storage code**

Refreshing tokens safely in Claude Platform Linked billing (Claude Platform OAuth, in beta) takes six stored values per customer connection: `refresh_token`, `access_token`, `expires_at`, `refresh_expires_at`, an `on_hold` flag for a refresh token that might have been used, and a `hold_reason` of `"lost"` or `"invalid_grant"`. Anthropic's Python sample leaves reading and writing the secret store to the developer as two stubs, and supplies a helper that loads the app's JWT from a file. The six values, with both tokens declared as `field(repr=False)`, make up the `ConnectionTokens` dataclass.

```python
def client_assertion() -> str:
    return Path(os.environ["CLIENT_ASSERTION_FILE"]).read_text().strip()


def load_tokens(connection_id: str) -> ConnectionTokens:
    raise NotImplementedError("Read the tokens from your secret store.")


def save_tokens(connection_id: str, tokens: ConnectionTokens) -> None:
    raise NotImplementedError("Write the tokens to your secret store.")
```